Priya, a data analyst, built a workspace in Claude for metric definitions and kept it to herself while it was unfinished. Now it is ready for the whole company, and she is about to rebuild it from scratch with wider access.

Rebuilding is unnecessary. On Team and Enterprise plans, the visibility of a classic Claude project you created can be switched at any time:

1. Open the project and click "Share" to the right of the project name.
2. Under General access, click "Only people invited" and select "Everyone at [your organization]".

The project is then public, so everyone in the organization can view and use it. The reverse also works: click "Everyone at [your organization]" and select "Only people invited" to make it private. Public projects and project sharing need to be enabled for the organization, as admins can turn either off.